Three days into a coding bootcamp, Devraj had installed Claude Code and was using it only to type questions and read answers. He could tell it did far more, but long reference pages put him to sleep, and he learns best by watching something happen and then trying it.

For him the fitting command is `/powerup`, which helps you discover Claude Code features through quick interactive lessons that come with animated demos. He starts it inside a Claude Code session by typing it at the beginning of a message:

```
/powerup
```

If he forgets the exact name, typing `/` followed by a few letters filters the command menu until it shows up. Since the lessons are quick, Devraj fits one in between his course exercises.